The code exchange is the last step in linking a customer for Linked billing, a Claude Platform OAuth beta feature. Once the customer approves the app, `auth.claude.com` redirects the browser back with a one-time code, and the browser delivers it to the product's back end. The back end sends the code to `auth.claude.com` and receives the connection's ID and OAuth tokens, the connection being the tie between the customer's Claude organization and the app. Anthropic can then bill that organization for requests the back end makes for the customer.